A freelance translator named Tomasz asked Claude to make a one-page introduction to his services, and he likes the result. Now he wants clients to be able to open it from a link, but he has never dealt with web hosting.

With the WeInc connector from the Claude marketplace, he can say "put this page online". WeInc then hosts that exact page, the one Claude made, as a real website. The site gets its own web address and a contact form whose messages reach Tomasz as its owner.

This suits someone in his position because two technical steps disappear: there are no files to download and no hosting to set up. He needs a WeInc account, which is free to create at my.we.inc, and Claude asks before anything goes live.